A platform engineer named Tomasz is building a small HTTP wrapper so that teammates can add network rules for Claude's sessions without writing curl commands. He has the URL and the JSON body, and he wants a known-good set of headers to bake in.

His wrapper calls Create Bundle Domain, the beta Claude Tag endpoint of the Claude API that adds an allow or block rule to a Bundle. Anthropic's reference example for this call sends four headers:

```bash
-H 'Content-Type: application/json'
-H 'anthropic-version: 2026-10-21'
-H 'anthropic-beta: experimental-claude-tag-2026-10-21'
-H "Authorization: Bearer $ANTHROPIC_API_KEY"
```

The first declares a JSON body, the second names the API version, the third names the Claude Tag beta, and the fourth carries the API key. Tomasz attaches all four to each POST to `/v1/organizations/claude_tag/bundles/{bundle_id}/domains`.